**The cases of `match call.name`**

`match call.name` routes each `tool_use` block in Anthropic's Python loop for Claude async tools on the Messages API. The `run_tests` case starts the tests in the background and answers immediately with a running result (`"status": "running"`). The `list_packages` case answers immediately with a final result, `api, web`, even while tests run. The `wait` case is passed over and answered later. Any other name fails:

```python
case _:
    first_results.append(
        {
            "type": "tool_result",
            "tool_use_id": call.id,
            "content": f"Unknown tool: {call.name}",
            "status": "failed",
        }
    )
```